Some spending in the Default Workspace on Claude Platform, Managed Agents sessions for instance, may go uncounted by the cap set on that workspace. An administrator who wants that usage bounded should rely on the organization's spend limit, which does cover it. Apart from this gap on the Default Workspace, the control that serves as the final backstop for everything a workspace spends is the workspace spend limit.